`claude-opus-4-1-20250805` was the API name of Claude Opus 4.1. On June 5, 2026, Anthropic deprecated the model and told the developers using it that retirement on the Claude API was coming. That retirement took place on August 5, 2026. Because retired models are no longer available, a Messages API request on the Claude API that names this ID receives a 404 `not_found_error`. Anthropic lists `claude-opus-4-8` as the recommended replacement. Partner-operated platforms, such as Amazon Bedrock, keep their own schedules.